# Two Executives on Claude: Quantium's CEO and COO Compared

Anthropic's case study on Quantium, a data analytics and AI consulting company, quotes two of its leaders. Adam Driussi, Co-founder and CEO, spoke about the company's direction and its clients. Ben Chan, Chief Operating Officer, spoke about choosing Claude and about coaching inside the firm.

**Driussi on why AI is in every role.** Quantium had spent over two decades using AI to extract real value from data, Driussi said. The arrival of generative AI convinced the company that the way businesses operate and make decisions would be completely reshaped. Quantium responded by embedding AI into every role. "It's not a separate initiative; it's how we work," he said.

**Chan on why Claude.** In Chan's assessment, Claude processes complex information quickly while protecting sensitive data. He also pointed to values: "The alignment between Anthropic's focus on responsible AI development and our own ethical standards was crucial in our decision."

**Chan on coaching.** Claude had fundamentally changed how Quantium approaches coaching and development, according to Chan. Feedback reached teams more often and more consistently, and leaders could turn from basic review cycles to deeper strategic conversations.

**Driussi on clients.** The CEO said Quantium was now taking the practical insights from its own transformation to its enterprise clients globally. The aim he described was to help those clients move beyond AI experimentation and create genuine competitive advantage, which he said will determine which businesses thrive in the coming decade.